**Recognizing an MCP tool call by its name**

A tool name that starts with `mcp__`, continues with a server name, and ends with `__` plus a tool name belongs to an MCP server tool in the TypeScript Agent SDK. The full pattern is `mcp__<server>__<tool>`, and it is dynamic: the actual string depends on which server and which tool are involved. The arguments passed to any tool named this way are described by `{ [k: string]: unknown }`, an object with string keys and values of unknown type. The SDK calls that type `McpInput`.